Six model IDs pair up by version number: `claude-mythos-5` with `claude-fable-5`, `claude-mythos-5-1` with `claude-fable-5-1`, and `claude-mythos-5-2` with `claude-fable-5-2`. An application built on any of them on Claude Platform can catch a `refusal` stop reason in its own code, send the declined request to a second model, and keep the conversation there. These are the Claude Mythos and Claude Fable models supported for retrying a refused request on another model.